**Q: My Claude Managed Agents agent is a general assistant and I don't know what it'll be asked to do. I figure I should enable the web tools just in case, right?**

No, an open-ended job is exactly the case where they stay off. Set `enabled` to true on `web_fetch` or `web_search` only when the job, as described, needs the web. A general-purpose agent that might someday want to look something up doesn't meet that bar.

In the Java SDK, the off state is written on the agent toolset builder:

```java
BetaManagedAgentsAgentToolset20260401Params.builder()
    .addConfig(BetaManagedAgentsWebFetchToolConfigParams.builder().enabled(false).build())
    .addConfig(BetaManagedAgentsWebSearchToolConfigParams.builder().enabled(false).build())
    .build()
```

If you're setting the agent up for someone else, tell them how to switch the web on: change `.enabled(false)` to `.enabled(true)` for the tool that the job requires.